# How to manage Claude Code cloud scheduled tasks from the terminal

A cloud scheduled task, formerly called a routine, is a saved Claude Code configuration (a prompt, repositories and connectors) that runs automatically in the cloud. The feature is in research preview on Pro, Max, Ultra, Team and Enterprise plans. In the Claude Code CLI, the `/schedule` command handles both creation and upkeep.

**1. Create the task from inside the repository.** A task needs GitHub access to clone code, so Claude checks whether your account has access to the repository where you ran `/schedule`. When it doesn't, Claude adds a setup note that names how to grant it. GitHub access can be granted in two ways. On Team and Enterprise plans, neither method is usable until an Owner of your Claude organization turns it on.

**2. Trim the connectors.** Connectors are the claude.ai integrations on your account, and a new task includes every one that is currently connected. Remove the ones that the task doesn't need, which limits the tools Claude can reach during a run. You can manage connectors with `/schedule update` or at claude.ai/customize/connectors, and the task's creation and edit dialogs also let you add them.

**3. Use the subcommands.**

```
/schedule list
/schedule update
/schedule run
```

The first shows your scheduled tasks, the second changes one, and the third starts one immediately.

**4. Ask what happened.** With Claude Code v2.1.227 or later, `/schedule` also takes a plain-language question about run history:

```
/schedule why did my nightly review do nothing this morning?
```

Claude answers with the task's recent runs, each with its status and a link that opens it on the web. It also reads a run's log and explains the tool errors, permission denials and final result.